**Worked example: following one web app through Railway**

This example traces a hypothetical web app through three capabilities that the cloud provider Railway describes in its Claude Marketplace listing: deploying, previewing changes, and observing and scaling.

**Stage 1: the first deployment.** The app's code lives on GitHub, so the developer ships it from there, and Railway supplies TLS (encryption for network connections) automatically. GitHub is one of four routes. Had the code existed only on the developer's machine, a local directory would have served. An app already packaged as a Docker image could have been deployed in that form, and a developer starting without code could have chosen a one-click template.

**Stage 2: a proposed change.** A teammate opens a pull request, which is a proposal to merge new code. The team spins up an isolated Railway environment for it and looks at the change there. The environment has its own variables. Railway offers the same kind of isolated environment for staging and for experiments, and it presents the feature as a way to preview every change.

**Stage 3: watching production.** After the change ships, the developer checks on the app. Railway shows logs, metrics and deploy history in one place.

**Stage 4: growth.** Traffic rises, and Railway gives the developer two ways to respond. One is to add replicas, meaning additional running copies of the service. The other is to raise the CPU and memory.